A failed preserved-thinking check on the Claude API means a thinking block no longer matches its conversation after an edit to `system`, `tools` or earlier messages. Where the check is enforced, the default outcome is a rejected request. A request field lets the developer opt into dropping the failing blocks instead; that field needs a beta header, and so does the response's list of dropped blocks. Dropped blocks go unbilled, but total session cost can still rise because the model may think again to rebuild them.